**I've been assuming I should join the Zoom session first and hook up my event listener once I'm in. Is that the order suggested for Flutter?**

No, the recommended order is the reverse. The Zoom plugin, a partner-built plugin in Anthropic's knowledge-work-plugins GitHub repository, puts listener registration second in its lifecycle for Zoom Video SDK apps written in Flutter. The app registers a `ZoomVideoSdkEventListener`, together with its app state handlers, after the SDK has been initialized with `initSdk(initConfig)` and before it calls `joinSession(joinConfig)`. Joining is the third step, so in this workflow the listener and the handlers are already in place when the app enters the session.